**I was going to authenticate the Linked billing PAR call by pasting a credential into my config once. How is the app supposed to prove who it is?**

A value pasted once won't last. In Linked billing (Claude Platform OAuth, beta), the app authenticates its pushed authorization request to `auth.claude.com` with a client assertion, a JWT from your identity provider for your app's **Expected audience**. The JWT rotates, so read it for each request. Two body fields carry it, shown here in Python:

```python
import os
from pathlib import Path

assertion_fields = {
    "client_assertion_type": "urn:ietf:params:oauth:client-assertion-type:jwt-bearer",
    "client_assertion": Path(os.environ["CLIENT_ASSERTION_FILE"]).read_text().strip(),
}
```

Keep this file separate from your operator service account's federation JWT in `ANTHROPIC_IDENTITY_TOKEN_FILE`, because the two usually need different audiences.